Developers who want to build their own recording solution, run AI processing on Zoom meeting content, or feed a media pipeline can work with unprocessed audio and video frames taken straight from the Zoom SDK. This technique is called raw recording. It is documented in the "Raw Recording" use-case guide, which belongs to the general skill of the partner-built Zoom plugin in the GitHub repository anthropics/knowledge-work-plugins.